**Q: If a protected path on Windows is still readable through an allow that srt wrote earlier, srt refuses to start the session, right?**

No, the session still starts. The README for Anthropic Sandbox Runtime (srt) gives the reasoning for its Windows (alpha) support: refusing every session over an object you cannot change would cost you the sandbox and close nothing. Adding a deny for each command is no fix either, because that deny would have to be written to the same access list, the one that can no longer be written. srt reports the path among the `unprotected` items, and the item's `reason` gives the command that removes the leftover entry.